A game studio engineer gave Claude a place to run code and hoped its scripts would fetch crash reports through his existing tool. Instead the model itself still requests every report, and the raw logs keep filling the conversation.

His tool definition lacks the `allowed_callers` field. In the Claude API, a tool without `allowed_callers` defaults to model-only invocation, so code in the code execution environment cannot call it. The feature he wants is Programmatic Tool Calling (PTC), in which Claude writes code that calls tools programmatically, and each tool must be opted in. In Python, with the caller value from the Claude Cookbook tutorial of November 24, 2025:

```python
crash_report_tool["allowed_callers"] = ["code_execution_20250825"]
```

Only tools that are safe for programmatic or repeated execution should receive this field. Requests must also use the beta messages API with `"advanced-tool-use-2025-11-20"` in `betas`.